A compaction request to the Claude Messages API can fail because of a passing condition on the server. Since the cause is transient, sending the request again is the correct action. If the failure occurs before any stream has started, the response has HTTP status 529, and the value of `error.details.error_code` that identifies it is `compaction_unavailable`.